**Choosing which adapter methods to write for your backend**

Connecting the Claude Agent SDK to your own storage starts with two methods, one to write transcript entries and one to read them back: `append` and `load`. What else to add follows from the features you want. If resumed sessions should restore subagent transcripts, write `listSubkeys`. Removing sessions through `deleteSession()` calls for `delete`. Reading metadata for all sessions in one call calls for `listSessionSummaries`, and `listSessions` backs the `listSessions()` helper. These are the TypeScript names; Python's are `list_subkeys`, `delete`, `list_session_summaries` and `list_sessions`. An object built this way is a `SessionStore` adapter.